# Memo to the cost owner: thinking tokens when a chat moves between Claude Opus 5 and Claude Fable 5.1

Input token counts shift when one conversation on the Claude API changes models. The cause is preserved thinking, the practice of sending earlier `thinking` blocks back in `messages`. A replayed block is billed when the model serving the request uses it.

**Moving up.** Claude Fable 5.1 reads blocks written by Claude Opus 5 or Claude Fable 5. They are fed to the model and counted in input tokens, and `input_transformations`, the list of what the API changed, is `[]`. The upgrade needs no client work. Blocks from Claude Opus 5 carry no conversation record for Claude Fable 5.1 to compare, so an edit placed before them leaves them valid. Only the turns that Claude Fable 5.1 writes after the migration can break.

**Moving down.** Neither Claude Opus 5 nor Claude Fable 5 can read Claude Fable 5.1's blocks. The API omits them from that call and does not bill their tokens. As of 2026-09-03 this produces no 400, whether `prefix_mismatch_behavior` is `"error"` or `"drop_block"`. It also produces no diagnosis header, which belongs to the prefix check, the test for edited history. The evidence appears with the beta header on, as one entry per omitted block:

```
{"type": "thinking_dropped", "reason": "model_binding_mismatch", "path": ...}
```

**Coming back.** The omission lasts for one request, because the API never edits your `messages` array. If the client kept the history intact, Claude Fable 5.1 reads every block on its return: its own earlier ones, the older model's, and those written afterward. In a conversation observed through four turns, a Claude Fable 5.1 block written after the older model's turn was valid.